Phoenix by HG Insights, a B2B (business-to-business) data plugin in the Claude marketplace, uses agent-based automation to answer complex business questions, according to its listing. The listing names sales, marketing and strategy teams as the groups that it helps, and says those teams can make data-driven decisions on three subjects: target accounts, market sizing and competitive positioning.